Campers asking a reservation finder for a lakeside pitch wait while it checks park after park. The developer, working in Python, wants a line saying what was found and where the search goes next.

Progress updates, Claude's short notes between tool calls, provide it. Showing them on the Messages API takes three steps: set `display` to `"updates"` inside `thinking`, send the `thinking-display-updates-2026-08-18` beta (the setting is in beta), and show every thinking block that has text.

```python
client = anthropic.Anthropic()

response = client.beta.messages.create(
    model="claude-opus-5-5",
    max_tokens=16000,
    thinking={"type": "adaptive", "display": "updates"},
    betas=["thinking-display-updates-2026-08-18"],
    tools=tools,        # the finder's tool definitions
    messages=messages,  # the conversation so far
)

for block in response.content:
    match block.type:
        case "thinking" if block.thinking:
            print(f"Update: {block.thinking}")
```

The model must be a supported one, as `claude-opus-5-5` is. It can skip an update or write a short remark as a text block, so the finder displays text blocks as well.